A tenant with no legal background gets a note from her clinic saying an answer was filed. She doesn't remember anyone asking her a question, and the student who wrote the note wonders how to avoid that confusion next time.

The client-letter skill in the legal-clinic plugin of Anthropic's claude-for-legal repository handles this in its plain-language check. When a template includes a legal term the client might not know, the skill tells Claude to explain it the first time it appears. Its example uses this very word:

"We filed your 'answer' — that's the document that tells the court your side of the story."

The term stays in the letter, with an everyday explanation beside it. The rule sits alongside the check's other requirements: short sentences, no jargon and an enforced reading level target.